On the train to campus, Aisha wants to read her Civil Procedure cards as plain files. She would also like to compare last month's exam forecast with the newer one, but she doesn't know where either was saved.

The law-student plugin in Anthropic's claude-for-legal repository keeps these files under a `law-student/` folder in her working directory:

```
law-student/
├── flashcards/
│   └── [subject]/cards.md
└── exam-forecasts/
    └── [class]/
        └── forecast-[YYYY-MM-DD].md
```

Flashcard decks are stored per subject, so each subject has its own folder containing a `cards.md` file. Exam forecasts are grouped by class and versioned, with the date in each file name. Aisha opens the subject folder under `flashcards/` to read her deck. She then opens the class folder under `exam-forecasts/` and uses the dates to tell the two forecasts apart.